Protocol revision 2026-07-28 is the revision on which an MCP server had to be connected, and the server also had to support tasks, for Claude Code to run its long tool calls in the background. On Nov 6, 2026, this worked in the Claude Code terminal and was not yet available in VS Code or the desktop app. The feature with these conditions was the public beta of MCP tasks.